**Q: How does quote-build compare two different hour estimates for the same op, and when does it raise a flag?**

A: In the Claude for Manufacturing plugin's quote-build skill, the highest available rung of the hours ladder (routing, closed-job actuals, geometry-derived, first principles) is the operation's basis. Where two or more rungs exist, the variance is computed in code:

```
(other − basis) ÷ basis
```

It is calculated separately for setup and for run, and each result goes in the figures block. Any variance above the threshold is flagged. The threshold is the `Variance flag threshold` value in the Plant context, the block holding the plant's own settings. When the plant has set none, the skill uses 15% and labels it "default threshold, not plant-set".